Entries in the `fallbacks` list may define their own `thinking` under the Claude API's server-side fallback beta, but one type belongs only on the request's top-level `thinking`. Placing it on an entry makes the API answer with a 400 `invalid_request_error`. You can either move that setting up to the request or choose a different thinking type for the entry. The restricted type is `between_tools`.